A climbing gym's training app lets members upload short clips of their attempts. The developer wants written descriptions of what happens on each climb and currently has coaches watch every clip and type notes.

Claude Opus 4.5 and Claude Opus 4.6 can be used to analyze videos by breaking them up into frames. The app splits each clip into still images, gives those frames to Claude as images, and asks it to describe what they show, such as where the climber's feet are placed along the route.

This approach suits these two models because their vision capabilities are improved over previous Claude models. They perform better on image processing and data extraction tasks, particularly when multiple images are present in context, and a set of frames from one clip is exactly that kind of input.